To make a Claude support chatbot look as though it is typing its reply live, the front end has to accept incoming pieces of text, called chunks, and render each one the moment it lands. The application also needs some way to store the complete answer for users who leave and come back. Those three jobs cover receiving, displaying and saving. The remaining step, which comes first in order, is getting the chunks from Claude through the Anthropic Streaming API.